**Q: What do teams actually run on a timer with Claude Code's cloud scheduled tasks? Looking for ideas.**

Here are two examples that use a schedule trigger on a cloud scheduled task (formerly a routine, in research preview).

**Backlog maintenance** runs every weeknight in your repository, with your issue tracker added as a connector. The task reads issues opened since the last run, applies labels, assigns owners based on the area of code referenced, and posts a summary to Slack so the team starts the day with a groomed queue.

**Docs drift** runs weekly. The task scans PRs merged since the last run, flags documentation that references changed APIs, and opens update PRs against the docs repository for an editor to review.